Keeping a Claude Enterprise member from being blocked by their spend limit starts with acting while some room remains. The admin can get in touch with the member, approve their pending increase request if one exists, or raise the cap outright. The last choice looks like this in the Python SDK, with `amount` in minor units such as cents:

```python
client = anthropic.Anthropic()

spend_limit = client.beta.organization.spend_limits.set(
    scope={"type": "user", "user_id": "user_01AbCdEfGh"}, amount="75000"
)
```

The Spend Limits API endpoint for setting this per-user override is `POST /v1/organizations/spend_limits`.